# Worked Example: One Managed Agent, Two Sessions (Python SDK)

A developer needs the same small file task run more than once and wants to avoid redefining the agent each time. Managed agents, which are agent loops that Anthropic hosts, separate the reusable definition (the agent) from the single run (the session).

The agent comes first. It uses `claude-opus-5` and the agent toolset, Anthropic's bundled collection of file, bash and web tools. Because those tools cover the task, the developer writes no tool definitions. The calls live under `client.beta`.

```python
import anthropic

client = anthropic.Anthropic()

agent = client.beta.agents.create(
    name="Line Counter",
    model="claude-opus-5",
    system="You are a helpful agent that completes small file tasks.",
    tools=[
        {"type": "agent_toolset_20260401", "default_config": {"enabled": True}}
    ],
)
```

Next is an environment, the description of where the agent runs:

```python
environment = client.beta.environments.create(
    name="line-counter-env",
    config={"type": "cloud", "networking": {"type": "limited"}},
)
```

Both sessions point at the same agent. The first carries a title, and the second omits it because `title` is optional. The agent's ID goes in `agent`, and the environment's ID goes in `environment_id`.

```python
first = client.beta.sessions.create(
    agent=agent.id,
    environment_id=environment.id,
    title="Count lines demo",
)

second = client.beta.sessions.create(
    agent=agent.id,
    environment_id=environment.id,
)
```

Three of the five stages are now complete: agent, environment and session. What remains for each session is to send events in and stream events out, opening the stream with `client.beta.sessions.events.stream` before calling `client.beta.sessions.events.send`. The application never runs a `while` loop of its own. It exchanges events, having delegated the loop, the sandbox and the ability to resume work to Anthropic.